At least double the available time and money, estimated at several billion Korean won, is what a conventional rebuild would have required for one Korean construction company's 20-year-old project management system, according to Anthropic's case study. Going offshore offered no fix, because consistency suffers when dozens of developers work in parallel on a poorly documented codebase. The system handled projects from order win to final settlement, and the move to a modern stack had a fixed deadline and a tight budget. This engagement became the one on which LG CNS validated its approach built around Claude Code.